**Q: New to the TypeScript Agent SDK here. When the `Agent` tool returns, how can my code tell whether the subagent actually finished or was just started somewhere else?**

Check the `status` field. `AgentOutput`, the type that carries the subagent's result, is a union discriminated on `status`, which takes three values:

- `"completed"` for finished tasks
- `"async_launched"` for background tasks
- `"remote_launched"` for tasks Claude Code dispatched to a cloud session

Each value comes with its own set of fields, so switch on it before reading anything variant-specific:

```typescript
import type { AgentOutput } from "@anthropic-ai/claude-agent-sdk/sdk-tools";

function describe(result: AgentOutput) {
  switch (result.status) {
    case "completed":
      return result.content;
    case "async_launched":
      return result.outputFile;
    case "remote_launched":
      return result.sessionUrl;
  }
}
```